A high-signal eval, for hill-climbing a Claude-powered app, is the eval or slice that gives the most signal per token, and it is the one to pick when several are available. It has three properties. The mechanism being tuned actually drives the score. Run-to-run variance stays low even at small rep counts, a rep being one repeated run of the eval. And the mechanism is inspectable, so the reason a variant won can be seen.